An events coordinator runs live auctions over video and asks her web contractor for moderator buttons: hand the meeting to someone else, add a helper, remove a disruptive bidder, pause someone's participation, and close the session.

For a full-page Client View integration of the Zoom Meeting SDK for Web, the zoom-meeting-sdk-web skill (in the partner-built Zoom plugin of Anthropic's knowledge-work-plugins repository) lists four host controls. `ZoomMtg.makeHost` and `ZoomMtg.makeCoHost` assign roles, `ZoomMtg.expel` removes a participant, and `ZoomMtg.putOnHold` is called with `bHold: true`. Separately, `ZoomMtg.leaveMeeting({})` leaves the meeting and `ZoomMtg.endMeeting({})` ends it. The skill writes the argument as `userId` for `makeHost` and `expel` but as `oderId` for `makeCoHost` and `putOnHold`:

```javascript
ZoomMtg.makeHost({ userId });
ZoomMtg.makeCoHost({ oderId });
ZoomMtg.expel({ userId });  // Remove participant
ZoomMtg.putOnHold({ oderId, bHold: true });

ZoomMtg.leaveMeeting({});
ZoomMtg.endMeeting({});
```